A city transit planner pastes a ridership spreadsheet of roughly 2,000 rows into each request and asks Claude Sonnet 5 for average boardings per route. The numbers often disagree with her own calculations.

For aggregate questions such as sums and averages, the Claude Platform has an alternative to placing data in context: upload the CSV through the Files API and give the request the code execution tool, `code_execution_20260120`.

Anthropic tested 25 aggregate questions over a 1,862-row CSV on August 19, 2026, with exact-match grading, on Claude Sonnet 5 and Claude Opus 5. The in-context approach could not complete at the default thinking setting. With thinking disabled, a 4,000-token output cap, and no prompt caching, Claude Sonnet 5 answered 6, 7, and 7 questions correctly in context over three runs, an average of 26.7%. The planner's tool should upload the file and stop pasting rows.